**Guaranteed tool input schemas after a 400 error**

An application moves to Claude Fable 5.1 or Claude Mythos 5.1, and some of its tool-use requests start failing with a 400 error. One cause to check is the type set in `tool_choice`. Neither model accepts `any` or `tool`, while requests using `auto` or `none` behave as they did before. If the application's goal is tool inputs that always match the schema, two features provide that guarantee on these models: structured outputs and strict tool use.